**Where the generator never writes in the Anthropic Python SDK**

A contributor looking for code that is safe from regeneration in the Anthropic Python SDK has three places to look. Most of the SDK comes out of a generator that works from the OpenAPI spec, while helpers, tool runners, credentials and middleware are written by hand and layered above it. According to the CLAUDE.md of anthropic-sdk-python, the directories that the generator leaves entirely alone are `src/anthropic/lib/`, `examples/` and `tests/lib/`.